**I'm new to MCP tunnels on Claude Platform and I see there's a "proxy" container next to cloudflared. What does it do?**

The proxy is Anthropic's routing component, and it has three jobs. It terminates inner TLS, the second TLS session that runs through the tunnel between Anthropic's back end and the proxy itself. It validates that the IP addresses of upstream servers, meaning the MCP servers in your private network, fall within an allowed range. Finally, it routes each request to the right upstream MCP server based on hostname.

cloudflared handles transport: it opens the outbound connection and carries encrypted traffic to the proxy. Both containers run inside your network. MCP tunnels are a research preview feature.